Create Service Account in the Claude API can be called from curl with a JSON body that contains only `name`:

```bash
curl https://api.anthropic.com/v1/organizations/service_accounts \
    -H 'Content-Type: application/json' \
    -H 'anthropic-version: 2026-10-21' \
    -H "Authorization: Bearer $ANTHROPIC_API_KEY" \
    -d '{
          "name": "ci-deploy-bot"
        }'
```

This creates a service account, a non-human workload identity, called `ci-deploy-bot`. Despite the variable name `$ANTHROPIC_API_KEY`, the Bearer value has to be an OAuth access token with the `org:admin` scope; an Admin API key is not accepted. The `anthropic-version` header is optional.